A hotel group's developer already has working cost reports based on project labels and now adds the labels that staff put on single chats. She wonders whether she must learn a new set of rules.

Three sets carry over. In Claude Platform's Usage and Cost Analytics API (beta, header `analytics-usage-cost-2026-08-24`), chat and session tags, requested with `claude_apps`, follow the project tag rules here:

* **Request logs:** A filter such as `tags[claude_apps][cost_code][]=CC-4410` puts its key and value in the URL, so both can appear in logs. Grouping by the tag keeps the value out, though the key remains.
* **Keys and values:** Values are case-sensitive and keys aren't. Values for one key combine with OR, and different keys with AND.
* **Parent organization keys:** A key that reports across child organizations gets a `400` error when grouping or filtering by these tags. She uses each hotel organization's Analytics API key.